Every week a restaurant manager attaches the same supplier price lists to new chats, and she wants them kept with her ordering project instead. She uses Claude Desktop on third-party (3P).

In Claude Desktop 20.3155.0 or later, users can add files to a project on the project's page. The app stores them in a folder that it creates under `~/Claude/Projects/` and adds that folder to the project. In a Chat conversation inside a project, Claude has read-only access to project folders.

Her administrator should check one setting, `allowedWorkspaceFolders`, which limits the project folders that Claude reads. When the list is set and doesn't allow the folder under `~/Claude/Projects/`, Claude Desktop 20.24353.0 or later keeps the added files in a folder on the list instead.